**Q: Once our owner adds the Databricks connectors, Claude can see everything in the workspace, right? Including tables I'm locked out of?**

No. When you sign in to the Databricks connector with your own Databricks account, Claude can only access the data that you can access. Access follows your permissions in Unity Catalog, the layer through which the integration reaches your organization's data, and the same limit covers functions: Claude can execute only those that your account has permission to use. A table that your account is locked out of is therefore unavailable to Claude in your analysis as well. Note the condition attached to this rule, which is that you signed in with your own Databricks account.